**Q: Could someone show me a full `managed-settings.json` that keeps the sandbox required but gives Claude its iOS Simulator tools back? How do I check it worked?**

This file does both for Claude Code Desktop on macOS, where the iOS Simulator pane is in public beta:

```json
{
  "sandbox": {
    "enabled": true,
    "allowUnsandboxedCommands": false
  },
  "allowMobileSimulatorToolsOutsideSandbox": true
}
```

The two `sandbox` keys alone turn the tools off on Claude Desktop v5.1231.0 or later, and the last key turns them back on. Be aware that the build scripts and apps Claude runs with these tools run on the Mac outside the sandbox.

On each Mac, have the user quit and reopen Claude Desktop so it reloads managed settings. To confirm, have a developer open the simulator pane and ask Claude to build and run their app.